**`gatewayInternalNetworks`: value format**

The managed Claude Code setting `gatewayInternalNetworks` (v2.1.268 or later) is an array of strings holding up to four IPv4 CIDR blocks. Each block ranges from `/8` to `/32`, no two may overlap, and none may overlap private space.

```json
{
  "gatewayInternalNetworks": ["203.0.113.0/24"]
}
```

The block shown is a documentation range and has to be replaced with the organization's own. Claude Code refuses documentation ranges, the ranges VPN and NAT64 clients use locally, and reserved space that no network is numbered from, such as multicast.